**I keep rewriting the same status update for different groups, some weekly and some monthly. Is there anything in Claude Cowork for that?**

Look at `/stakeholder-update`, a skill in the Product Management plugin for Claude Cowork. It generates a stakeholder update tailored to two things: the audience who will read it and the cadence on which it goes out. Those are exactly the variables you are adjusting by hand. The same plugin also includes `/metrics-review`, which has a different job: it reviews and analyzes product metrics with trend analysis and actionable insights. Use `/metrics-review` when you need to work out why a number moved, and `/stakeholder-update` when you need an update shaped for particular readers. If an admin manages your plugins, the plugin may not be available to you yet.